**How to spread an initiation report over several sessions**

The initiating-coverage skill in Anthropic's financial-services repository splits an equity research initiation report into five tasks, which can be done in different sessions.

1. **Set up the folders.** The skill recommends one subfolder per task:

```
ProjectFolder/
├── Task1_Research/
│   └── [Company]_Research_Document.md
├── Task2_Model/
│   └── [Company]_Financial_Model.xlsx
├── Task3_Valuation/
│   └── [Company]_Valuation_Analysis.pdf
├── Task4_Charts/
│   ├── chart_01.png
│   └── ... (25-35 files)
└── Task5_Report/
    └── [Company]_Initiation_Report.docx
```

2. **Start with Task 1 or Task 2.** Company research depends on nothing, and financial modeling needs only historical data. Both can run at any time, including in parallel. Their instructions are in `references/task1-company-research.md` and `references/task2-financial-modeling.md`.

3. **Request Task 3 once Task 2 is done.** Valuation requires the model, and its methodology is in `references/task3-valuation.md`.

4. **Request Task 4 after Tasks 2 and 3.** Chart generation follows `references/task4-chart-generation.md`.

5. **Leave Task 5 for last.** Report assembly requires all four earlier tasks and follows `references/task5-report-assembly.md`. These five instruction files sit apart from the main skill file in order to keep the skill lean.

6. **Point to earlier files when the session changes.** Within one session, a task's outputs are automatically available to the tasks that follow. In a different session, you must reference them explicitly. The skill's own examples are:

```
"Use Task 3 with the model from yesterday at [path]"
"Use Task 5 with the research document at [path]"
```

With the recommended layout, the first `[path]` would lead to the workbook in `Task2_Model` and the second to the markdown file in `Task1_Research`.